**Q: Started a selection with the mouse in Claude Code, need more lines than fit on screen. Keyboard options?**

Use `Shift`. In fullscreen rendering, the research-preview renderer of the Claude Code CLI, these keys extend a selection that is already active:

- `Shift` with the arrow keys grows the selection from the keyboard.
- `Shift+↑` and `Shift+↓` also scroll the viewport once the selection reaches the top or bottom edge, so it can continue past what is visible.
- `Shift+Home` extends it to the start of the current line, and `Shift+End` to the end of that line.

Keep `Shift` held while using the arrows, because in the normal prompt view a plain arrow key clears the selection.